**Why does `` KEY=!`cmd` `` in my Claude Code SKILL.md show up unchanged instead of running?**

The position of the `!` is the cause. Claude Code recognizes the inline `` !`<command>` `` form, which runs a shell command and inserts its output before Claude sees the skill, only when `!` is at the start of a line or immediately after whitespace. In your line it follows `=`, so the placeholder stays literal text and the command does not run.

Add a space before the `!`, or move the placeholder to the start of a line:

```markdown
Node version: !`node --version`
```

Here `!` follows a space, so Claude Code runs `node --version` and injects the result.